Felt wait and total time are different quantities in a Claude API application, and one change improves the first more than the second. That difference matters only if somebody is present to feel the wait. A person reading an answer as it arrives benefits, while a process that no one observes has no felt wait to shorten. The change in question is streaming, which suits watched responses and is skipped for unwatched callers.